**Code review question: I wrapped my Managed Agents custom tool reply in `try/catch` and log whatever gets thrown. Good enough for TypeScript?**

It catches too much. The failure to tolerate is the 400 that Managed Agents (beta) can return when a `user.custom_tool_result` comes after the calling thread was archived. In a loop following dynamic workflow runs, check the class and rethrow everything else:

```typescript
try {
  await client.beta.sessions.events.send(session.id, {
    events: [{
      type: "user.custom_tool_result",
      custom_tool_use_id: event.id,
      content: [{ type: "text", text: result }],
    }],
  });
} catch (error) {
  if (!(error instanceof Anthropic.BadRequestError)) throw error;
  console.log(`Answer to ${event.name} refused: ${error.message}`);
}
```

With that first line in the `catch`, only an `Anthropic.BadRequestError` is logged and skipped, and any other error propagates out of the loop.